Before the install sync of a Claude Enterprise MCP tunnel on Argo CD, the Application needs the chart's values. Reused values deserve a check first: if they set `setup.skip: true`, the setting has to be `false` for this sync. The values themselves are placed in the Application's `source` block, under the key `helm.valuesObject`.